The top-level `compaction` parameter cannot be combined with `max_tokens: 0` on the Claude API; a request carrying both is rejected. This matters for prompt cache keep-alive requests, which refresh the 5-minute cache by re-sending the previous request with `max_tokens` set to 0. A compaction request made through compaction on demand should therefore not be replayed as a keep-alive.